**I called the workspace rate limits endpoint expecting every limit that applies to my workspace, and most of them seem to be missing. Is it broken?**

It is most likely working as designed. The Claude API's beta List Workspace Rate Limits endpoint, `GET /v1/organizations/workspaces/{workspace_id}/rate_limits`, does not return everything unless you ask it to. Its `include_inherited` query parameter defaults to `false`, so a plain call returns only the groups and limiter types that have a workspace-level override, meaning a value stored for that workspace in place of the organization's value. A group with no override is left out entirely, and within a group that is returned, limiter types without an override are left out too. Send `include_inherited=true` to have the inherited values listed as well.